During an on-call shift, Joel gets asked what a particular role allows. He has a terminal open, the role's ID and an API key, and no time to write a program.

One curl command to the Claude API's List RBAC Role Permissions endpoint answers the question. The endpoint is in beta, and the RBAC Roles API it belongs to is available to Claude Enterprise organizations only. Joel sets `RBAC_ROLE_ID` to the role's ID and `ANTHROPIC_API_KEY` to his key, then runs:

```bash
curl https://api.anthropic.com/v1/organizations/rbac_roles/$RBAC_ROLE_ID/permissions \
    -H 'anthropic-version: 2026-10-21' \
    -H "Authorization: Bearer $ANTHROPIC_API_KEY"
```

The key travels as a Bearer token in the `Authorization` header, written in double quotes so that the shell expands the variable. The `anthropic-version` header, here `2026-10-21`, is optional. A 200 response lists the role's permissions in its `data` array.